To tell whether a Claude Enterprise organization still has older seats, an administrator can look at Organization settings > Organization and access. Seeing the seat types "Chat" and "Chat + Claude Code" there marks a legacy setup, provisioned before the single Enterprise seat took over. Having Standard and Premium seats marks the second kind of legacy plan, the seat-based plan. Either kind transitions to the current seat when it next renews.